Sometimes one Slack channel needs Claude to reach something the other channels don't have. In Claude Tag (Team and Enterprise plans), a channel's own access adds to what it inherits, so the extra item can be attached to that channel alone. Go to `claude.ai/admin-settings/claude-tag`, select the channel on the **Channels** tab, and find **Claude's access** on its page. Clicking **Add** there offers choices that include **Connector**, **Domain**, and **Bundle**.